The recommended NDA triage prompt for Claude Cowork, run with your playbook and standard mutual template in the working folder, reads:

```
Triage this NDA against our NDA playbook. For each criterion in the playbook, mark whether this paper meets our standard. If everything passes, mark it cleared and route for signature. If anything is off-standard, list only the exceptions with a one-line reason each so counsel reviews just those.
```

It turns triage into the team's fixed checklist and gives Claude a binary decision, which lets standard paper move without a lawyer touching it. The length limit keeps the exception list scannable, so counsel knows which clause to open.